**Someone told me the Zoom plugin's planning skill splits a build into four stages, starting with a prototype. True?**

That's correct. The skill is plan-zoom-integration, in the partner-built Zoom plugin in Anthropic's knowledge-work-plugins repository. The fourth step of its workflow tells Claude: "Break implementation into phases: prototype, core integration, reliability, and launch." Prototype is listed first, followed by core integration, then reliability, with launch named last. Phasing happens after Claude has captured the user flow and success criteria, picked the Zoom surface, and defined auth requirements. The result shows up in the finished plan, where delivery phases are one of the listed outputs.